**A stderr warning about input, yet the run continues**

Suppose a parent process starts Claude Code non-interactively and then disconnects its end of standard input. The run goes ahead, working from the prompt given as a command-line argument, and the problem is reported as a warning on stderr. That is the fallback `claude -p` uses whenever Claude Code is unable to read stdin, so a script that expected its piped data to arrive can look at stderr for the warning.